**Q: How do I pull a bundled config file or template into a Claude Code plugin command?**

Reference it with the @ file syntax and a path starting at `${CLAUDE_PLUGIN_ROOT}`, the variable that resolves to the plugin directory's absolute path. For configuration, the plugin-dev plugin's command-development reference uses this line:

```markdown
Configuration: @${CLAUDE_PLUGIN_ROOT}/config/deploy-config.json
```

Its template example loads a bundled template and applies it to a file that the user names:

```markdown
---
description: Generate report from template
---

Use this template: @${CLAUDE_PLUGIN_ROOT}/templates/api-report.md

Generate a report for @$1 following the template format.
```

Two file references appear in that command. The first points inside the plugin, while `@$1` points to the user-supplied file given as the first positional argument.